**Q: I've built plenty of web apps, but multi-engagement state in Zoom Contact Center is new to me. How should drafts be organized, and when do I load or drop them?**

Key them by `engagementId`. The Zoom plugin in Anthropic's knowledge-work-plugins repository recommends, in its Contact Center lifecycle guide, storing both drafts and workflow state under that identifier so each engagement has its own data. When the context switches, meaning the agent moves to another active engagement, load the target engagement's state. When an engagement reaches its end state, finalize or clear the data for that engagement. These are steps four through six of the guide's pattern, following SDK configuration, the initial context and status query, and event subscription.